**Can I still follow the Docker Compose quickstart for self-hosted Claude Managed Agents if my archive came without a `compose` folder?**

No, the commands won't line up with what you have. A missing `compose` directory identifies the archive as an earlier release, and the quickstart's commands are written for the current one. Ask your Anthropic account team for the current release and use that archive for the quickstart. The situation differs if you already have a deployment running from the earlier release. To move it to the current release, follow the guide "Upgrade self-hosted Claude Managed Agents".